On AWS, one way of using Claude keeps the data retention policy of the first-party Claude API unchanged. Customers can ask for zero data retention (ZDR) there, and it is enabled for each organization separately. They can also rely on HIPAA readiness for protected health information, provided the feature is both eligible and supported on the platform. This offering is Claude Platform on AWS, which should not be confused with Amazon Bedrock, whose own retention and compliance documentation governs its controls.